`ga4-event-definition-drift` belongs to GA4 Skills by Automations.app, a read-only plugin on the Claude marketplace for Google Analytics 4 (GA4). It diagnoses duplicate GA4 events, renamed events, and changes to registered custom dimensions and key-event definitions. The skill works from sanitized event-level aggregates and change evidence.